# Debugging Notebook: Resuming Saved Conversations on Claude Mythos 5.1

Goal: learn which parts of our save-and-resume path upset the prefix check. Claude Mythos 5.1 has preserved thinking, so on the Claude API each thinking block we send back is tested against its prefix (`system`, `tools`, earlier messages).

**Entry 1. Suspect: the new worker and new session ID.** Cleared. The check reads content only and takes no notice of sessions, IDs, or users. A fresh request or a fork with identical content passes.

**Entry 2. Suspect: request ordering.** We wondered whether the API remembers the last request for comparison. It doesn't use it. The reference point lives in each block's `signature`, where the model recorded a fingerprint of the prefix at the moment the block was produced. Every block is measured against its own record.

**Entry 3. Suspect: the loader.** Our loader discards thinking blocks whose text is empty. In one saved chat with blocks A, B, C, D, it removed C. Blocks aren't compared as content, but those sent must be an unbroken run: each one except the first needs the same preceding thinking block it originally had. D now follows B, so the check fails. Sending B, C, D would be fine, as would A, B, C or none at all. Fix: store and return assistant turns exactly as received.

**Entry 4. Suspect: the attached spec sheet.** Still open. The check normally compares what we sent and not what Claude read. This file goes by URL, though, and for such files the API compares what it fetched. The same holds for an MCP tool list on the Claude API. Next step: find out whether the hosted file was replaced between save and resume.